An engineering manager asks Tomás, who runs the observability stack, which codebases account for most of the company's Claude Code activity. He already collects Claude Code's OpenTelemetry metrics and events, but he has been guessing the repository from each developer's team.

The environment variable he needs is `OTEL_METRICS_INCLUDE_REPOSITORY`, added in Claude Code 2.1.269 (September 11, 2026). It tags OpenTelemetry metrics and events with `vcs.*` repository attributes, so the data itself says which repository it relates to and Tomás can group his dashboards by those attributes.

Commit events have one more condition. They get the `vcs.ref.head.*` attributes with `OTEL_LOG_TOOL_DETAILS`, a separate variable. For a dashboard that uses both kinds of attribute, Tomás configures these two variables on the developers' machines:

```
OTEL_METRICS_INCLUDE_REPOSITORY
OTEL_LOG_TOOL_DETAILS
```